Claude Sonnet 4 (`claude-sonnet-4-20250514`) and Claude Opus 4 (`claude-opus-4-20250514`) were retired on June 15, 2026. Every Claude API request to either model now returns an error. Anthropic recommends upgrading from Claude Sonnet 4 to Claude Sonnet 4.6, and from Claude Opus 4 to Claude Opus 4.8. Researchers can request ongoing access through the External Researcher Access Program.